A database-minded developer opens the Chat SDK × Claude Managed Agents quickstart (`managed-agents/chat-sdk` in anthropics/claude-quickstarts) and searches for the table that links each browser chat to its agent session. She cannot find one.

No such table exists, because of the order in which things happen. The page creates the Managed Agents session first: it calls `POST /api/sessions`, which runs `sessions.create()`. The returned ID goes to `useChat`, the hook that drives the browser chat, as its `threadId`, so every message in that conversation lands in that session.

On the server, the bridge (the code between the Chat SDK handler and Managed Agents) recovers the session ID from the thread ID with `adapters.web.decodeThreadId` and uses it directly. Since the conversation ID and the session ID are one value, nothing needs to be looked up.